The workspace ID for Claude Models on Google Cloud (Anthropic managed) is a value that begins with `wrkspc_`, for example `wrkspc_01AbCdEf23GhIj`. It identifies the workspace that your API calls use. Look it up in the Claude Console under **Settings > Workspaces**. If you can't open the Claude Console yourself, ask someone who can open it to send you the ID.